**How Claude decides whether to call a tool**

Offering a tool in a Claude Messages API request leaves a decision to be made: call it or not. In Anthropic's Python calendar example, which uses `claude-opus-5-6` and `tool_choice={"type": "auto", "disable_parallel_tool_use": True}`, Claude makes that determination from what the user asked and from the text explaining the tool. A scheduling request fits a tool that says it creates calendar events. That explanatory text lives in the tool definition's `description` field.